Following notes from a counterpart at another agency, Elena goes looking for the place to see account balances in Claude for Government. She is a tenant administrator, managing her agency's deployment across every organization, yet the tab her counterpart described isn't in her navigation. She starts to wonder whether her access was set up wrongly.

A missing tab can be expected behavior. Some tabs of the tenant admin portal, such as **Billing**, appear in the navigation only when they are available to the tenant, the agency's overall deployment. Billing is the page that shows each billing account's balance and sets spend caps limiting how much each organization can draw from it. Two agencies may therefore see different sets of tabs, and Elena's navigation shows Billing only if it is available to her tenant.